Employees at a logistics firm on the Claude Enterprise plan tell the organization's owner that they can't find any way to give Claude their packaged workflows. The feature they want is skills, which give Claude specialized knowledge and workflows, and it depends on two organization-level settings.

The owner goes to Organization settings > Plugins & skills, clicks the "Policy" tab, and makes sure that both Cloud code execution and file creation and Skills are enabled. On Enterprise plans, owners must check both settings.

The same path applies to Team plans, where the feature is already enabled by default at the organization level. One exception exists: for organizations with HIPAA readiness or other regulated configurations, skills are off by default, and an admin can enable them.